"Let Claude work across files" is the toggle in the Settings of each Claude for Microsoft 365 add-in (Excel, PowerPoint, Word, and Outlook) that turns on cross-app mode, where Claude reads from one app and makes changes in another. Its default depends on the plan: on for Pro and Max, off for Team and Enterprise. Because the toggle is per-device, it has to be enabled in every host the user wants to coordinate from.